**Source tags in `reg-feed-watcher`**

The `reg-feed-watcher` skill in anthropics/claude-for-legal tells Claude to tag every citation and regulatory item with where it came from. The tags are `[Federal Register]`, `[<regulator> RSS]`, `[CourtListener]` or the specific MCP tool name for connector-retrieved items, `[web search — verify]` for web results, `[model knowledge — verify]` for items from the model's training data, and `[user provided]` for pasted items. According to the skill, items tagged `verify` carry higher fabrication risk than tool-retrieved items and should be checked first. The tags must never be stripped or collapsed.